The change ticket for a landscaping company's crew-scheduling assistant needs a closing task, and its author isn't sure what counts as finished after the new signer's certificate goes live.

For a Claude Enterprise MCP tunnel where you supplied the server certificate, the replacement of its certificate authority (CA) ends with revoking the old CA. An Owner or Primary Owner does this: they open the tunnel's page from **Organization settings > Tunnels** in claude.ai and, under **Certificates**, revoke the CA whose fingerprint matches the old one you recorded at the start.

The request waits until the tool-call test through the tunnel has passed. Revocation makes requests fail immediately on any install still using that CA, until an Owner adds it again or you replace it. The ticket's last line can read: "Test passed; ask Owner to revoke CA with old fingerprint."